**Writing a runbook entry for "first call problems" on Claude Models on Google Cloud (Anthropic managed). Which symptoms have standard checks?**

Two do.

**Permission error.** Confirm that `claude.googleapis.com` is enabled on the project being called; `gcloud services list --enabled --project=my-project-id`, with your project ID substituted, shows this. Then confirm that the caller holds `roles/claude.user` or `roles/claude.admin` on that same project. If the role was just granted or the service was just enabled, wait briefly and retry, because either change can take a moment to apply.

**Empty Usage page.** No data on the Claude Console's Usage page after the first call may simply be a delay. Usage data can take a few minutes to show up, so look again after that interval.